After wiring up ringing, connected and ended calls, a junior programmer at a landscaping company assumes the phone integration is finished. His reviewer asks whether texts, notes and contact lookups produce anything the code should listen for.

They do. The Zoom plugin for Claude includes a reference called the Smart Embed Event Contract, which lists 12 core event types emitted by Zoom Smart Embed. Seven of them relate to calls. The other five are:

```
zp-sms-log-event
zp-save-log-event
zp-notes-save-event
zp-contact-search-event
zp-contact-match-event
```

Code that handles only the call events therefore misses five of the 12 core types. He can compare his handlers against the full list, add the ones the company's app needs, and, as the contract advises for unknown types, send anything unrecognized to structured logs.